An admin who is entering an OTLP endpoint and choosing content-capture settings, with a collector and storage that the organization operates itself, is setting up OpenTelemetry logging for Cowork or Claude Code. Data then arrives as a pushed stream. If no such setup took place, and a reviewer instead sends HTTPS requests with an existing Compliance Access Key to query and export conversations from Anthropic-hosted systems, the mechanism is the Compliance API's local or remote session endpoints. Those endpoints are available only to Claude Enterprise organizations.